Who decides when a growing tool conversation gets summarized, the API or your application? Claude's beta SDK tool runner, the helper that automates the agentic loop, supports either answer. Leaving it to a token count is called compaction at a token threshold; choosing the timing yourself is compaction on demand. Mixing them on one runner doesn't work, since on-demand compaction is blocked whenever `context_management` holds an entry of type `compact_20260112`.